**Up to five more attempts, and a switch that may go unnoticed**

Five is the maximum number of times an interrupted cleanup of Outlook data is attempted again, with a retry taking place the next time a task pane opens. Separately, a change of Claude account can pass undetected when the earlier account was never signed in on an add-in version with this behavior. Both points describe the deletion of Claude for Outlook data that Claude for M365 carries out at a sign-out or an account switch.